**Q: I'm tired of hand-writing the "read the call, run my function, post the result" plumbing for every Claude project. Is there something built in?**

Use the tool runner in the Claude SDK. It runs your tools and sends the results back to Claude automatically.

Here is what it replaces. Done by hand, a call to a client tool (one that executes in your application) means finding the `tool_use` block in Claude's response, running the operation, appending the assistant message, adding a user message with a `tool_result` block whose `tool_use_id` matches the call, and making another request. The tool runner takes over that round trip, so it's the option to choose when you want Claude calling your own functions without writing the exchange yourself.